`launch from the parent checkout` and `Run the resume from the project checkout` are phrases found in Claude Code worktree refusal or resume messages. Both mean that you launched Claude Code from inside the worktree, the separate git working directory tied to the session. Launch it from the main checkout instead. Nothing about the worktree has to be rebuilt, so there is no need to recreate it.